# Runs, arms and thresholds in Claude Code plugin evals

A case in `claude plugin eval` is a realistic prompt with one or more graders, and it can be executed in two *arms*. The with-arm loads the plugin under test. The other arm is a baseline without the plugin, which shows what the plugin adds. The `--ablation <mode>` option selects between the layouts: `none` runs a single arm, and `with-without` adds the no-plugin baseline. When the option is absent, the mode is decided case by case.

Repetition is controlled by `--runs <n>`, which counts runs per case per arm. If you omit it, a case's own `runs` value applies, and a case without one gets 3 runs.

Passing is judged against `--threshold`, a number from 0 to 1 with a default of `1.0`. A case passes when its with-arm score reaches or exceeds the threshold, and a single case that falls short makes the command exit 1. The baseline plays no part in that decision. The delta, meaning the with-plugin score minus the without-plugin score, is reported but never alters the exit code. Trouble writing or publishing the HTML report leaves the exit code unchanged as well.

Two models shape a score. `--model` names the model for the agent under test; its fallback order is the case's `model`, then `ANTHROPIC_MODEL` if set, then Claude Code's default. `--judge-model` names the model behind `llm` and `baseline` graders and defaults to the model used for background tasks. In CI, pin `--model` so that a model rollout is not misread as a plugin regression, and pin both so that scores remain comparable over time.

```bash
claude plugin eval . --runs 5 --ablation with-without --threshold 0.8
```